**Verify the release: when it happens and who does it**

"Verify the release" is the step that comes ahead of deploying a release of the MCP tunnel stack in Claude Enterprise. It applies to both deployment methods, Helm on Kubernetes and Docker Compose on a Linux host, and it does not change between them. Moving an existing install to a later release has its own procedure, called "Upgrade to a new release."